**Exercise: run an effort sweep on Claude Opus 5**

*Background.* Effort is the parameter that sets how much Claude Opus 5 thinks. A sweep runs the same evals (your own test tasks with a scoring method) at several effort levels and compares the results. Prompts written for Claude Opus 4.8 perform well on Claude Opus 5 without changes, but effort defaults inherited from a prior model should be measured again.

*Procedure.*

1. Record a baseline at `high`, which is the default on Claude Opus 5.
2. Repeat at `medium` and `low`. These levels give strong quality for a fraction of the tokens and latency of higher settings, and they are your primary control over token cost and response time.
3. Add a run at `xhigh` for the demanding coding and agentic tasks in the set.
4. For each run, log quality, tokens, latency and the length of the visible reply.
5. Adopt a lower level wherever quality holds.

*Reading the results.*

Visible reply length may not follow the effort level. Reducing effort on Claude Opus 5 can shrink the amount of thinking without reliably shortening what the user reads, so treat that column as a prompting matter.

Code review tasks deserve a separate look. Claude Opus 5 keeps its review accuracy at lower effort, which makes it practical to run a quick pass when a change is submitted and schedule a deeper pass afterward.

*Extension.* If the application handles images, test it with and without any vision workarounds that were added to the prompt for earlier models. Claude Opus 5 might not need them.